The restock skill in Anthropic's Small Business plugin tells Claude how to deliver the reorder plan when the owner's output preference is docx, md, notion or canva. The content stays the same and takes that form: a DOCX or markdown file, a Notion page created via the connector (in a named destination, never overwriting), or a Canva Doc created via the Canva connector (a new design each run, named with the date, with tables turned into lists). If Notion or Canva is not connected, Claude is to fall back to the visual artifact, an HTML page, and say that is why.